**Two expired logins, two behaviors**

Hana, a recruiter, has Claude prepare a candidate digest each morning. On Monday nothing started until she logged in again. On Thursday the digest arrived, but without data from one connected service.

Both results are expected for scheduled tasks (prompts saved with a schedule) in Claude Desktop on third-party (3P).

Monday was her own sign-in. Where users sign in to the organization's gateway, inference provider, or bootstrap server, runs wait while that sign-in has expired. Claude Desktop notifies the user to sign in again, and the runs start after that.

Thursday was a connector. A connector that isn't signed in doesn't hold the run back. The run continues without it, and the notification reads **Reconnect** or **Couldn’t use**, followed by the connector's name, which tells Hana which one to sign in to.